**Keeping a production approval in human hands**

A production approval written as a Claude Code slash command can be limited to user invocation, take a deployment ID and allow only gh commands in Bash:

```yaml
argument-hint: [deployment-id]
disable-model-invocation: true
allowed-tools: Bash(gh:*)
```

The ID reaches bash through the first positional argument:

```markdown
Deployment details: !`gh api /deployments/$1`
```

An HTML comment in the body states that the command requires human judgment and cannot be automated, and the last line asks the user to type "APPROVED". The plugin-dev plugin's frontmatter reference presents this as its "Manual-Only Command".